The per-message form is the variant of Claude's effort setting that leaves the prompt cache intact when effort changes during a Messages API conversation. Its alternative, changing the top-level effort mid-conversation, can invalidate all or part of the cache. The benefit has a limit: per-message effort keeps the cache only on the models and `thinking` settings that accept it. A developer should confirm that both the chosen model and the `thinking` setting qualify before depending on it.